**When a disabled MCP App widget can become live again**

A widget copy that looked outdated can turn out to be the newest one. This can happen in Claude when an MCP App widget stops waiting for its server election key, joins the `BroadcastChannel` election with a fallback value, and then receives the real key. Three steps follow: take the server key in place of the fallback, rerun the comparison against every peer already recorded, and broadcast the new key so other copies revise what they know. The comparison writes its result to `superseded`, and that value may change back to live.